After reading through the first portfolio page Claude produced, a documentary editor feels it is close but not finished. The structure works, yet the page lacks the character of the sites he admires, and he is tempted to discard it and go back to a template.

Reaching a final webpage design with Claude can take iteration, meaning more than one round of prompting. After the first output, the user assesses what is missing and prompts for improvements. The editor opens the page, notes that the typography feels standard and that his strongest film sits too far down, and tells Claude in the same conversation what he would like to be different. He then looks at the revised page and asks again if something is still missing.